Matching each statement in Claude's answer to its evidence is possible because of how the response is laid out. The answer may be spread over multiple text blocks, and a block can pair one of Claude's claims with the list of references that back it. This layout appears on the Claude API when the citations feature is enabled on the request's documents.